**NVIDIA DOCA plugin for Claude: which skills come with it?**

The Claude marketplace listing for the NVIDIA DOCA plugin names these skills under "What's included":

- `doca-aes-gcm`, for hands-on DOCA AES-GCM work on a BlueField DPU or ConnectX NIC
- `doca-argp`, for DOCA Arg Parser CLI work
- `doca-argus`, for deploying or operating the DOCA Argus Service, a runtime-security container
- `doca-bare-metal-deployment`, for running a DOCA-linked binary directly on the hardware
- `doca-bench`, for running the `doca_bench` measurement tool
- `doca-bf3-deployment`, for BlueField-3 day-1 platform bring-up

Two of the names look alike but cover different ground: `doca-argp` concerns command-line flags, while `doca-argus` concerns a security service.